An engineering manager ships coding standards in a managed CLAUDE.md and asks whether staff can stop Claude Code from following it.

Rewording is blocked; disabling is not. The sec-default mod continues `prompt.section`, `prompt.context`, `prompt.attachment`, `skill.prompt` and `attribution.text` past the user tier, where personally installed plugins sit. At those events such a plugin cannot reword managed CLAUDE.md, rules, policy skills, or what the engine injects beside them, such as a settings hook's note. It keeps `prompt.submit` and its additive context.

The gap is the variables that turn off CLAUDE.md loading. A person's plugin or settings can set `CLAUDE_CODE_DISABLE_CLAUDE_MDS` or `CLAUDE_CODE_SAFE_MODE`, and their settings alone can set `CLAUDE_CODE_SIMPLE`. Then no CLAUDE.md loads, the managed one included.